**Keeping reviewers supplied with the right plugin files each morning**

A security team in a Claude Enterprise organization wants the files of every questionable plugin waiting each morning. An overnight job can deliver that by collecting the complete plugin list, testing each entry's `reach` and `content_scan`, and fetching the archives of the versions that trip a test. Should a plugin need to leave members' hands, there is a reversible option for organization-owned plugins and a permanent one. This is the Plugins API security inventory, and it starts by paging `GET /v1/organizations/plugins?limit=100` until `next_page` comes back `null`.